An IT reseller's Go webhook receives quote requests and asks Claude for the contact details. The developer has been digging through the response message, looking for the JSON text to pass to an unmarshal call.

The Claude Go SDK can do that step itself. In its struct-as-schema route for structured outputs, which is in beta, the code declares a variable and passes its pointer as `Schema`. The SDK unmarshals Claude's reply into that variable:

```go
var contact ContactInfo
_, err := client.Beta.Messages.New(context.Background(), anthropic.BetaMessageNewParams{
	Model:     anthropic.ModelClaudeOpus5_6,
	MaxTokens: 1024,
	Messages: []anthropic.BetaMessageParam{
		anthropic.NewBetaUserMessage(anthropic.NewBetaTextBlock(quoteRequest)),
	},
	OutputConfig: anthropic.BetaOutputConfigParam{
		Format: anthropic.BetaJSONOutputFormatParam{Schema: &contact},
	},
})
if err != nil {
	panic(err)
}
fmt.Printf("%#v\n", contact)
```

Because the data lands in `contact`, the returned message can be dropped with `_`. The error still needs checking before any field is read. Using the stable `client.Messages.New` requires a raw JSON schema instead.